**`GET /v1/compliance/activities` (Query compliance activities)**

`GET /v1/compliance/activities` is an endpoint of the Claude API's Compliance API. It lists compliance activities for the authenticated tenant as a paginated list that can be filtered by various criteria. The tenant is the caller's parent organization. When the caller's organization has no parent, the tenant is that organization itself.

```
GET /v1/compliance/activities
```